Five to seven charts, mixed in among financial tables, are expected across four pages of an equity research initiation report, and each of those pages should combine a table with one or two charts. This call for very dense layout applies to pages 21-24, titled Financial Analysis & Performance, in the report template of the initiating-coverage skill from Anthropic's anthropics/financial-services repository.